Context editing works best on the Claude API when its clears are few and large. The feature removes stale tool results from the conversation, and every clear it performs costs a prompt cache write. A write to the 5-minute cache is priced at 1.25x the input price, so many small clears add many writes. Group the clearing into a few big batches instead.